**Can't Claude just stay in its worktree folder and point git at my main checkout with `git -C`? Seems like an easy way around Claude Code's isolation.**

Claude Code watches for that. In a worktree-isolated session, it blocks a Bash or Monitor command when the command's text shows that git is being redirected into the main checkout. The redirect can take several forms: `git -C`, the `--git-dir` option, a `GIT_DIR` or `GIT_WORK_TREE` variable, or a `cd` into the main checkout before git runs. The check depends on what Claude Code can read in the command itself. If git runs inside a script, or the command works out the path as it runs, it can still reach the main checkout. PowerShell commands get only the working-directory check, not this one.